Before a farming cooperative clears its harvest-season Slack channel from Claude, the developer writing the runbook must list what will disappear. One worry is a Bundle attached to that channel that the co-op wants to keep.

Channel removal in the Claude Tag API (beta, Claude Enterprise organizations only) deletes the channel's Bundle attachments but leaves the Bundles and their contents in place. The runbook's list of irreversible deletions should read:

* Stored settings and Bundle attachments
* Configuration that the API doesn't show, such as the channel's own lists of plugins, skills, and channel managers
* Claude Tag sessions and their transcripts, running sessions included
* Memory, meaning what Claude keeps about the channel between sessions
* Routines, which are scheduled tasks
* Artifacts published from the channel

Some data can remain, for example artifacts that a person now owns.